**Strict mode plus `defer_loading` in the Claude API: does the grammar cache break as tools get discovered?**

On Claude 5.5 and earlier models, it does not. For those models, `defer_loading` works independently of the grammar construction that strict mode performs. The grammar is built from the full list of tools, whether or not a given tool is deferred. Loading a deferred tool dynamically through tool search therefore doesn't alter what the grammar was built from, and grammar caching is preserved.

This comes in addition to the prompt caching benefit of deferral: deferred tools stay out of the system-prompt prefix, so discovering one leaves that cached prefix untouched too.